# Routing chat input while a Claude API async tool call is running

In a chat product built on Claude API async tools (with a model that supports them), people keep typing while a slow custom tool works. Claude waits for such work by calling the wait tool, and the application may *hold* that call, leaving it unanswered for a while. What to do with a new message depends on when it lands.

**During a hold.** A hold happens only when a call is running and the response called nothing but `wait`. Any other call in the response rules it out, including a server tool or MCP connector call with no result. A user message ends the hold, as do a result to send and the time limit. Answer the wait call, add any late results (outputs of earlier calls), and place the user's text last in that message. If a call stays running, Anthropic recommends ending the answer's `content` with a space and this text:

```text
If a message from the user follows that you have not answered and it needs a tool call, make that call now. Otherwise write your reply in a response with no call, even if you can only say that the work is still running. Do not call wait in that response.
```

**While Claude is calling other tools.** No wait call exists to answer, so that text has nowhere to go, and Claude's reply often doesn't reach the application. Queue a message that isn't urgent until Claude calls only `wait` or ends its turn.

**Display.** The interface can't count on a status line from Claude before each wait, because text ahead of a `wait` call doesn't always arrive as a `text` block.